**Does `model is not supported` mean my agent definition is broken? It pops up when I save the agent. We use self-hosted Claude Managed Agents with the plain Claude API.**

The message is about model lookup. With the `anthropic` provider (the default, which calls the Claude API) or the `bedrock` provider (Amazon Bedrock), saving an agent fails with `model is not supported` when the self-hosted server hasn't found the model that the agent names.

For a model newer than its release, the server usually finds it in the provider's model list, so check whether it can read that list. On `anthropic`, a gateway named in `ANTHROPIC_BASE_URL` might not serve it. On `bedrock`, look at the list permissions and `inference.list_models`, and consider that Bedrock may list the model under another ID.